A lecturer in analysis pastes a long problem into Claude Code, expecting hours of work to begin, and the session stops before the first round with a message that some helpers are missing from its agent list.

This stop is what the math-proof plugin's `/math-proof:siege` skill prescribes. The skill needs three sub-agents: `math-proof-judge`, `math-proof-worker` and `math-proof-worker-deep`. Each may be listed under that bare name or under a scoped name such as `math-proof:math-proof-worker`. If one of the three appears under neither, Claude is to tell the user that the plugin's sub-agents are not in this session's agent list and stop before round 1.

The remedy that Claude is told to give has three steps. The lecturer opens `/plugin` to check that math-proof is installed and enabled, restarts Claude Code, and gives the same `/math-proof:siege` line again.